**Q: I've traded vol for years and I'm picky about how realized is measured. What data and windows does the LSEG plugin's `/analyze-option-vol` use?**

It computes close-to-close realized volatility from a year of daily history. In step five, the `/analyze-option-vol` command in the LSEG Financial Analytics Plugin calls `tscc_historical_pricing_summaries` with these settings:

```
interval: "P1D"
tenor: "1Y"
```

From those prices it calculates realized vol over three windows: 20-day, 60-day and 90-day. Each figure is then compared to the matching implied vol tenor. The final report presents that implied vs realized comparison and opens by saying whether implied vol is rich or cheap relative to realized.